**Feasibility email: the log-triage agent on Bedrock**

Subject: Can the log-triage agent run on `bedrock-runtime`? Yes, with a redesign

I compared the proposal with what Claude supports on Amazon Bedrock's `bedrock-runtime` endpoint (the `InvokeModel` and `Converse` APIs).

**Drop these.** The proposal hosts the agent on Claude Managed Agents and reaches our ticket system through the MCP connector. The endpoint supports neither, and the same goes for Agent Skills and programmatic tool calling. It also has none of the server-side tools, so code execution, web search, web fetch and advisor are out.

**Keep these.** Tool use is supported, including the Bash tool, Text editor tool, Memory tool and Computer use tool.

**Swap these.** Server-side fallback through the `fallbacks` parameter becomes the client-side fallback pattern. Automatic prompt caching through the top-level `cache_control` field becomes explicit cache breakpoints.

**Try this for long sessions.** Compaction on demand summarizes a conversation. It is in beta, works only on supported models, and needs InvokeModel rather than Converse. Anthropic's Python SDK calls InvokeModel and places the beta name in the request body:

```python
from anthropic import AnthropicBedrock

client = AnthropicBedrock(aws_region="us-west-2")

response = client.beta.messages.create(
    model="global.anthropic.claude-opus-4-6-v1",
    max_tokens=16000,
    betas=["compact-2026-09-04"],
    messages=[
        {"role": "user", "content": "Group these errors by service."},
        {"role": "assistant", "content": "Billing, search, and login."},
        {"role": "user", "content": "Start with billing."},
    ],
    compaction={"type": "summarize"},
)
print(f"Stop reason: {response.stop_reason}")
```

Install the SDK with `pip install -U "anthropic[bedrock]<2"` for Claude Opus 4.6. The latest SDK sends API version `2026-10-21`, which models numbered 4.6 or lower don't support on Bedrock, and those requests can fail with a 400 error.